While preparing laptops for a coding workshop, Samir removed Claude Code's bundled skills and bundled workflows by setting `CLAUDE_CODE_DISABLE_BUNDLED_SKILLS` to `1`. Testing afterward, he finds that he can still type `/init` and `/doctor`, and he suspects the variable failed.

It worked as designed. With that variable at `1`, built-in commands like `/init` are hidden from the model, yet a person at the keyboard can still type them. `/doctor` remains typable in the same way as the built-in commands.

```bash
export CLAUDE_CODE_DISABLE_BUNDLED_SKILLS=1
claude
```

If Samir wants `/doctor` out of the attendees' sight, the bundled-skills variable is the wrong tool. A separate environment variable, `DISABLE_DOCTOR_COMMAND`, is the one that hides `/doctor`.